# Self-check exercises: await or not, on `anthropic` Python SDK 1.x raw responses

Each exercise concerns a value returned through `.with_raw_response`, the accessor that yields an `APIResponse` (sync client) or `AsyncAPIResponse` (async client) in 1.x.

**Exercise 1.** Update this 0.x code, where `client` is an `AsyncAnthropic`:

```python
raw = await client.messages.with_raw_response.create(...)
print(raw.headers["request-id"], raw.text)
message = raw.parse()
```

*Answer.* The first line stays, and both body reads gain an `await`:

```python
raw = await client.messages.with_raw_response.create(...)
print(raw.headers["request-id"], await raw.text())
message = await raw.parse()
```

On `Async*` clients, `parse()`, `json()`, `text()` and `read()` are all coroutines.

**Exercise 2.** A sync script stores `body = r.content`. Does it escape the upgrade?

*Answer.* It does not. `.content` and `.text` stopped being properties on both kinds of client. The line becomes `body = r.read()`, and `r.text` would become `r.text()`.

**Exercise 3.** A teammate writes `await raw.retries_taken`. Is that right?

*Answer.* It is wrong. `.retries_taken` is a plain attribute, like `.headers`, `.status_code`, `.url`, `.request_id`, `.http_response` and `.elapsed`. All seven are unchanged from 0.x and are never awaited.

**Exercise 4.** Inside an `async def`, a sync client runs `r = client.messages.with_raw_response.create(...)` with no `await`. Should `r.parse()` be awaited?

*Answer.* No. The client type, or an `await` on the `.with_raw_response` call, settles the question; the enclosing function alone does not.

**Exercise 5.** The same file calls `config.parse()` on an unrelated object. What changes?

*Answer.* Nothing changes. Edits belong only on values that trace back to a `.with_raw_response.` call, and no value is awaited twice.